It is two days before payday, and Sofia, a part-time bookkeeper, has just had her debit card declined on a Claude purchase. Her rent came out recently, and she is not sure how much is left in the account.

A low balance is one of the common reasons a payment to Anthropic fails. The payment method used for a Claude purchase must have sufficient funds to cover the total amount of the purchase.

Sofia should verify that her card can cover the whole total. Since she is unsure of her balance, Anthropic's recommendation is that she contact her bank directly for assistance. The bank is also the right place to ask about the decline itself, because Anthropic does not receive detailed reasons from issuing banks. If the funds fall short and she has another credit or debit card, she can use that one to complete the purchase.